Events that happen before a Claude Managed Agents session stream opens are never delivered on that stream. A PHP client that listed the history first and connected afterward could therefore miss whatever occurred between the two steps. Opening the stream first closes that gap, since the connection buffers new events while past ones are being listed. The reconnect order is stream open, history listed, stream iterated, and the beta SDK call that starts it is `streamStream()`.

```php
$streamingClient = new GuzzleHttp\Client(['stream' => true]);
$stream = $client->beta->sessions->events->streamStream(
    $session->id,
    requestOptions: ['transporter' => $streamingClient],
);
// next: $client->beta->sessions->events->list($session->id)
// last: foreach ($stream as $event)
```